An old nonconformance report (NCR) labeled with a given part is not automatically history for that part. Three signs disqualify it: an `ncr_part_differs` flag on the dataset's `ncrs` tab, an `ncr_dated_before_wo` flag on the same tab, or an ERP entry showing another part for the cited work order. Such a report still appears, marked unreliable, with both parts named and a statement of what would settle the matter. The check belongs to the history search in `ncr-writeup`, a skill in Anthropic's Claude for Manufacturing plugin.